**Starting over with a different account**

Elena signed in to her team's MCP server with the wrong test account, and the MCP Inspector keeps using that saved login. She was about to delete files from the Inspector's storage folder by hand.

The Inspector CLI's `--relogin` flag does the reset:

```bash
mcp-inspector --cli --transport http --server-url https://api.example/mcp \
  --relogin --method tools/list
```

Before connecting, the CLI deletes the stored OAuth for that server URL, and the authorization starts over. It also revokes the grant at the authorization server. If Elena wants to discard her local copy and leave the grant in place, she adds `--no-revoke`, which skips the revocation.

The flag works for HTTP and SSE servers only.